**`BetaUserProfileActionURL`**

`BetaUserProfileActionURL` is the object returned by the Create Action URL endpoint (`POST /v1/user_profiles/{user_profile_id}/action_urls`) in the Claude API's beta user profiles API. It represents a URL that the caller gives to the person who takes the requested action. The requested action is the one named in the `action` parameter of the request body, such as `{"type": "enroll_end_user"}`.